The ip-clause-review skill of Anthropic's ip-legal plugin has a precondition: Claude is told to load the practice profile, `~/.claude/plugins/config/claude-for-legal/ip-legal/CLAUDE.md`, before it reads the agreement. If that file is missing or still contains placeholders, the review stops. The prompt given for the placeholder case is: "Run `/ip-legal:cold-start-interview` first — I need to learn your practice profile before I can review IP clauses against it."